Completing a wide variety of tasks is possible when Claude is free to combine a set of basic tools in ways the developer did not expect. That freedom makes task completion far more flexible, and the user experience more flexible too, than a workflow's fixed series of Claude calls allows. The architecture that delivers it is the agent.